Which host is running a session that was sent to a Claude Code self-hosted environment? The session waits in a queue until the next available runner, one of the processes your organization deploys, claims it. You follow the session's progress and Claude's replies at claude.ai/code, while the runner's own output identifies the host. The runner that claimed the session reports its active count and capacity along with the line `Picked up session <session-id>`. Team and Enterprise plans have self-hosted environments in public beta.